**Q: Do I have to say the word "analyze" for the TRES report analyzer skill to kick in on my spreadsheet?**

No. The description of tres-report-analyzer, a skill in the TRES Finance plugin for Claude Code, lists many trigger phrases. When you upload a `.xlsx` file that came from TRES Finance, it is meant to trigger on "analyze", "summarize", "review", "check", "audit", "look at", "what does this show", "any issues", "anything interesting" or "walk me through". There is a second route as well: the skill is also meant to trigger when you upload an Excel file and mention TRES, reconciliation, balances, transactions, cost basis, roll forward or ERP sync.